The programme editor for a film festival is a Go app that has Claude draft synopses, and its calls are traced with OpenTelemetry. Asked to switch the traces to the "content" setting, the developer scrolls through the code that builds the message parameters, looking for a field to change.

That choice lives with the client. In the Anthropic Go SDK, the setting is called the content mode of the traces, and it is selected with `option.WithOpenTelemetryTracesContentMode`. The option takes a constant, for example `option.OpenTelemetryContentModeContent`, and is given to `anthropic.NewClient`:

```go
client := anthropic.NewClient(
    option.WithTracerProvider(provider),
    option.WithOpenTelemetryTracesContentMode(option.OpenTelemetryContentModeContent),
)
```

In this snippet `provider` is the app's OpenTelemetry tracer provider, the object that creates spans. The developer edits the one place where the client is constructed and leaves the code that builds the synopsis requests unchanged.